**Versions 0.6.5 and 0.10.0 of the Anthropic TypeScript SDK**

Version 0.6.5 of the Anthropic TypeScript SDK (anthropic-sdk-typescript), released on 2023-10-11, added the status code to error messages, exported a root error type from the package, and supported importing node or web shims manually. Version 0.10.0, released on 2023-11-21, listed one feature: the package could be installed directly from GitHub.